**Making a mid-conversation rule outlast the summary**

A tutoring app tells Claude partway through a lesson to give hints instead of full solutions, and the rule should still hold after the lesson so far has been summarized. With on-demand compaction, a beta Claude API feature, a system instruction inside the summarized range stops applying, and so does an effort level set there. The app waits for the student's next new `user` turn, states the rule again directly after it, and keeps it in all later requests. The vehicle for this is a fresh `role: "system"` message.